Years ago, someone at a waste-collection company hard-coded a 1,024-bit RSA key size into the script that makes server keys. A developer now wants to run that script so that Claude can use the pickup-route tools.

The resulting key would be too small for an MCP tunnel in Claude Enterprise. When you issue the tunnel's server certificate yourself, its key must be one of these:

- RSA of 2,048 bits or larger
- ECDSA on the named curve P-256, P-384, or P-521

The developer can raise the RSA size in the script to at least 2,048 bits or switch to ECDSA on one of the three curves. In either case the key goes in the PEM-encoded file `tls.key` and has no passphrase.